**`mcp_resource_to_file` and `client.files.upload()`**

The value produced by `mcp_resource_to_file` is a file object that fits the `file` argument of `client.files.upload()` in Anthropic's Python SDK. The helper is imported from `anthropic.lib.tools.mcp` and accepts a resource that the application's own Model Context Protocol (MCP) client has read with `read_resource`. Once the upload finishes, the returned object exposes the new file's ID as `id`. The code uses an `AsyncAnthropic()` client and an initialized MCP session named `mcp_client`.

```python
from anthropic.lib.tools.mcp import mcp_resource_to_file

file_resource = await mcp_client.read_resource(
    uri="file:///path/to/data.json",
)
uploaded = await client.files.upload(
    file=mcp_resource_to_file(file_resource),
)
print(uploaded.id)
```